Ingrid writes the help desk scripts for an insurance agency. Her draft for broken email assistance says simply, "Sign out and sign back in," the same line that she uses for most apps.

For Claude for Outlook, that line needs a warning in front of it. Logging out deletes the user's saved Outlook conversations, their writing style, and what Claude has learned about their writing. Users should hear this before anyone asks them to log out.

She also limits when the script asks for it. On an LLM gateway with `gateway_api_format: anthropic`, it applies only when `GET /v1/models` can't include any Claude models and the gateway can't serve the ID on the failed message's `model` line. On Foundry direct, where the add-in calls a Microsoft Foundry resource, it follows a new deployment, unless a test message works and the user doesn't need the model menu.